**What a restarted Google Cloud setup leaves behind**

The encryption key and roles from your first Terraform apply don't go away when you begin customer-owned storage setup again for Claude's Enterprise Frontier Safeguards (beta). Restarting means deleting the storage destination (Anthropic's record of the bucket), choosing a different bucket name, and working from a fresh, empty folder. Two failures require it. One is a bucket name that's already taken. The other is **Test setup** or the activate request saying another organization has used the bucket, in which case the first apply's bucket stays as well.